Deploying a monitoring connector to staging, a fintech developer finds that even `GET /v1/compliance/activities`, which has no ID in its path, answers 404 with only this message:

```text
Not found
```

In Claude's Compliance API, a bare `Not found` means either that the request did not authenticate or that the path does not exist. Any endpoint can return it, list endpoints included. The developer first confirms that the `x-api-key` header is sent and that the key starts with `sk-ant-api01-` (Compliance Access Key) or `sk-ant-admin01-` (Console Admin API key). A Developer API key (`sk-ant-api03-...`) does not work. If other paths succeed with the same key, the path is the next thing to check.

The Security posture endpoint is an exception: a bare `Not found` there does not mean the request failed to authenticate.